A sales rep from a losing vendor phones a junior buyer and asks who else bid, what they charged and where his company placed. The buyer has all of it in saved records and wonders whether those records can be passed along.

In the claude-for-manufacturing plugin, the supplier-bid contract defines two records: the supplier bid, written once per supplier response, and the selection record, written when the buyer states which bid they chose. The contract states, "Both records are internal." Nothing on them goes to any supplier.

It names three things specifically: the prices, the other bidders' names and the ranking. Those are exactly the three things the rep asked for, so none of them goes to him from these records. The contract ties the rule to *The outbound document check* in the plugin's `secret-config.md`.